**Surely `content_block_stop` hands over the finished text in a Claude stream, so I can skip the events before it?**

It doesn't carry any text. In a Claude Messages API stream, the closing event of a text block holds only its type and the block's `index`. The opening event has an empty `text` string. The words travel in `content_block_delta` events, inside a `delta` object with `"type":"text_delta"` and a `text` field:

```
data: {"type":"content_block_start","index":0,"content_block":{"type":"text","text":""}}

data: {"type":"content_block_delta","index":0,"delta":{"type":"text_delta","text":"Hello"}}

data: {"type":"content_block_stop","index":0}
```

Collect `delta.text` from each delta as it arrives, and treat `content_block_stop` as the signal that the block at that index is closed.